One of two teammates at a wedding-photography studio never received this morning's alert about a high-risk session. The other got it, but with nothing to click through to the console. Their album-layout agents run on a self-hosted Managed Agents server.

These alerts come from risk detection, which emails when a daily check finds new high-risk sessions. When an email was due and didn't arrive, send a test email, then search the server log for two phrases. On Kubernetes:

```bash
kubectl -n cma-server logs -l anthropic.com/role=server --tail=-1 --prefix \
  | grep -E 'risk detection email|refused some addresses'
```

The missing link is a separate matter: set `console.url` and apply the change. Use an `https` address containing only the scheme, host, and port.